`agent_toolset_20260401` is a tool type in Claude Managed Agents (beta) that enables the prebuilt agent tools. These include bash, file operations, web search, and more. It appears as the `type` value of an entry in the `tools` list when an agent is created, as in this argument to the Python SDK's `client.beta.agents.create`:

```python
tools=[{"type": "agent_toolset_20260401"}]
```